The `msg_...` ID that identifies a Claude API message response gets paired with a customer in the platform's own logs. For a platform offering Enterprise Frontier Safeguards (EFS) on Claude Platform, the rule is to record the message ID together with the user profile ID whenever a response has such an ID. That log can then help the platform trace Safety Cases and Access Transparency records to the customer they involve.